**I keep hearing about Cowork, but I thought Claude Code was the tool for getting real work done. How are the two related?**

Anthropic ties them together directly. In its announcement of Cowork plugins, the company wrote, "We built Cowork to bring the power of Claude Code to everyone." Cowork is therefore meant for a broad audience. The division of labor in Cowork, by Anthropic's account, is simple: the user sets the goal, and Claude delivers finished, professional work. Plugins, which bundle skills, connectors, slash commands, and sub-agents, were added on top of that arrangement so that users can go further in shaping how Claude works.